**Q: Can I try the On-Call Kit without hooking up any real tools?**

Yes. Anthropic's On-Call Kit has a 10-minute trial that needs no connections and no admin work. Clone the `anthropics/oncall-kit` repo anywhere, open Claude Code in it, and paste the one instruction from `test-fixtures/RUNBOOK.md`.

The whole setup then runs against a fictional team's 48-incident history: mining past incidents, drafting playbooks, the sign-off gates, and a graded validation against an answer key. Nothing real is touched, so stopping there leaves nothing to clean up.

This fixture is also the kit's regression test. After changing a skill (one of the markdown files that instruct Claude), re-run the fixture and diff the result against the key.